A training coordinator connected a folder of slide decks to a task, let Claude revise them, and hasn't opened that task in weeks. He has heard that old tasks get wiped and worries that the decks will vanish too.

The cleanup doesn't reach them. With the HIPAA configuration applied, Claude Desktop deletes Cowork (local mode) task folders after `cleanupPeriodDays` of inactivity, 30 days by default. It doesn't automatically delete folders a member connects to a task, including files that Claude created or changed there. It also leaves the Cowork files folder alone. That folder, `~/Claude` by default, holds artifacts, scheduled tasks, and project files.

For the organization's administrators, the same fact is a duty: Cowork (local mode) data lives on each member's computer, and securing and deleting these locations is the organization's responsibility.